Kwame builds a bookkeeping assistant on Claude with two kinds of buyers: solo freelancers and accounting firms with dozens of staff. He needs to tag requests by customer and can't decide whether a 40-person firm counts as one entry or forty.

With user profiles, the opaque IDs that a platform sends to Anthropic on each request made for a customer, the rule is one profile per end customer. A firm that buys the product is the customer, so it gets a single profile for the whole company. A freelancer who signs up as an individual is also a customer and gets a profile for that person. If Kwame wants to distinguish the accountants inside a firm, he keeps the firm's one profile and can also send an opaque identifier in `metadata.user_id`.